Remaining on a fully supported Claude 4-generation model leaves five choices on Anthropic-operated platforms, including the Claude API. Sorted by tentative retirement date, each a "not sooner than" date, they start at October 15, 2026 with `claude-haiku-4-5-20251001`. February 5, 2027 follows for `claude-opus-4-6` and February 17, 2027 for `claude-sonnet-4-6`. April 16, 2027 applies to `claude-opus-4-7`, and May 28, 2027 to `claude-opus-4-8`. Anthropic lists all five as Active. Dates on partner-operated platforms such as Amazon Bedrock can differ.